Request rules for Claude Sonnet 5 on the Claude API cover thinking and sampling. When the `thinking` field is absent, the model runs adaptive thinking. The manual thinking budget, `budget_tokens`, is removed. Sampling parameters set to non-default values are rejected, and the rule is stricter on API version `2026-10-21`, where any value for a sampling parameter is rejected. A raw HTTP request selects that version with this header:

```
anthropic-version: 2026-10-21
```